**Why optional MCP sessions would keep the same problems**

Making sessions optional in the Model Context Protocol (MCP) would leave their drawbacks in place. A session's lifetime would stay undefined, and results from list endpoints such as `tools/list` would still be uncacheable across session boundaries. Those defects hold under an optional model just as they did under the mandatory sessions of the spec in March 2026. This is the position taken by SEP-2567, the Final Standards Track proposal created on 2026-03-11, which removes the session concept and the `Mcp-Session-Id` header from the protocol.